Requests and notifications are two kinds of message in the Model Context Protocol (MCP). A request requires a response, which is called a result. A notification is one-way and needs no reply. Notifications can originate from the client or from the server, and each side is able to initiate communication at any time.